A shift supervisor would like the morning report dropped straight into the plant's Teams channel and a copy filed back into Microsoft 365. With the Claude for Manufacturing plugin, neither can be assumed. The plugin's binding rule, kept in its file `artifact-style.md`, reads: "Microsoft 365 is read-only by default. Write access is an admin opt-in and Teams has no write path at all. No skill may assume it can post a message or write a file back into M365." The two wishes therefore meet different limits. Writing to Microsoft 365 depends on an administrator opting in, while Teams offers the plugin no way to write. The plugin's command-center rules tell the skill to hand over ready-to-use text, as in "I don't post to Teams. Here's the text to paste," and the supervisor posts it.